**`--plugin-dir copy of "<name>" ignored: plugin is locked by managed settings`**

This entry appears in the **Errors** tab of Claude Code's `/plugin` panel. It means your organization's managed settings enable or disable that plugin by name. Claude Code ignores the copy you supplied with `--plugin-dir`, a flag that loads a plugin from a path, so that the flag can't override the policy.